**Building agents before and with Claude Managed Agents: a comparison**

Anthropic drew a before-and-after contrast when it described one of its Code w/ Claude 2026 sessions. The contrast concerns who does the supporting work underneath an agent, which Anthropic called a "layer." The table sets out that layer as Anthropic presented it.

| Part of the layer | How agent building used to go | With Managed Agents |
|---|---|---|
| Secure infrastructure | Took development cycles | Handled for the developer |
| State management | Took development cycles | Handled for the developer |
| Permissioning | Took development cycles | Handled for the developer |
| Agent loops | Reworked for every model upgrade | Handled for the developer |

Both columns reflect Anthropic's account. The past situation was put this way: "Building agents used to mean spending development cycles on secure infrastructure, state management, permissioning, and reworking your agent loops for every model upgrade." For the present, Anthropic said that Managed Agents, which is on the Claude Platform, now takes care of that layer as a whole.

The session that this comparison introduced was called "How to get to production faster with Claude Managed Agents." According to its billing, it would go through the fundamentals of how a production-grade agent is built and deployed. Rakuten was the company named in the billing, and the audience was told that it would hear firsthand how Rakuten is powering its work with Managed Agents.